**My app is built on the Agent SDK and reloads skills partway through a session. How long does that reload wait for downloads, and are slow skills lost?**

The mid-session skills resync that runs when an Agent SDK app reloads skills waits 30000 milliseconds (30 seconds) by default. You control it with the Claude Code environment variable `CLAUDE_CODE_SYNC_SKILLS_INSTALL_TIMEOUT_MS`, given in milliseconds.

Slow downloads aren't abandoned. When the timeout is exceeded, the reload carries on with whichever skills have arrived by then, and the remaining downloads finish in the background. If you would rather the reload wait longer, set a larger value:

```bash
export CLAUDE_CODE_SYNC_SKILLS_INSTALL_TIMEOUT_MS=60000
```